**Other paginated APIs I've used tell me how many items exist in total. What's the equivalent in Anthropic's Compliance API?**

The list endpoints have no equivalent: they return neither a `total_count` field nor a checksum. Evidence that an export run completed has to come from a log your client writes. Record five values for every run:

- the cursor you started from
- the terminal `last_id`
- the number of records exported
- the run timestamp
- the `request-id` of the final page

For the Activity Feed, the final page is the response where `has_more` is `false`. Don't substitute activity volume for this log, because the amount of activity in a period isn't a completeness check.